`API key has expired.` is a 401 message of type `authentication_error` from the Claude Compliance API. It indicates that the expiration date of a Console Admin API key (`sk-ant-admin01-...`) has passed. The fix is to create a new key and switch the integration to it. The other key type, the Compliance Access Key (`sk-ant-api01-...`), is not created with an expiration date.